**Policy changed. How do I fix what Claude Tag saved for our channel?**

Start by asking Claude, in that Slack channel, to show what's saved:

```text
@Claude what do you remember about this channel?
```

Then tell Claude to update the entry that's out of date. Suppose someone earlier posted `@Claude remember for this channel: conference sponsorships are capped at $5,000, and the events lead approves each one.` and the cap or the approver is now different. You would find that entry in channel memory and give Claude the new terms. Channel memory applies to everyone's threads in the channel, and people who ask about the policy get their answer from the saved entry.